**Application allowlists and SSH prompts in Claude Desktop**

Prompts from `ssh` reach the user through a separate program when Claude Desktop 4.16336.0 or later runs an SSH remote session on macOS or Linux. If devices are restricted by an application allowlist, that program needs an entry, and two callers must be able to start it: Claude Desktop and `ssh`. Linux installations keep it in the app's `resources` folder, while a Mac has it at `Claude.app/Contents/Helpers/claude-ssh-askpass`. The program is the sign-in helper, named `claude-ssh-askpass`.